**Sideloaded plugins** and **Opening from the browser** are Claude Code settings on the Claude for Government **Config** page, and both default to **Blocked**. **Sideloaded plugins** applies only to the Claude Code command-line tool and decides whether members can load plugins, agents, or connector files with a command-line flag. **Opening from the browser** decides whether Claude Code sets itself up to open from links in web pages and editors, with a prompt filled in. During early access, they appear once the agency has access.